Wiz, a cloud security company with over 2,000 employees, appears in an Anthropic customer story that gives two figures on engineering adoption. Its top 100 contributors have seen a 1.5x increase in merged PRs (pull requests) since adopting AI coding tools, a figure the story ties to AI coding tools in general. More than 90% of the company's engineers use Claude Code as part of their daily workflow.